**Q: I updated Claude Code and now it asks permission for a path it used to open without comment. Did something change in how it treats folders and symlinks?**

Two path-related changes arrived in Claude Code 2.1.327, and either could explain what you see. First, the release changed what counts as inside a working directory, so some paths now ask for permission. Second, path checks began refusing some symbolic links. The outcomes differ: the working-directory change produces a permission prompt, while the symbolic link change produces a refusal. Both apply to some paths and some links, not all of them. Anthropic's changelog entry for 2.1.327 doesn't list which links are refused or which paths are affected.